**Late-arriving timestamps and the polling cursor**

One remote session's activity time can be stored by the Claude Compliance API (Claude Enterprise) after a later time from another session, and a long turn can leave a timestamp 1 hour or more behind. A cursor set to the newest `updated_at` seen could jump over such sessions. Log when each run begins instead. If a run started at 14:00, paged to a `null` `next_page` and fetched its transcripts, it is complete, and the next `order_by=updated_at` request sets `updated_at.gte` near 12:00. Your first default-order listing supplies the first start time.